Rosa keeps an analytics dashboard for a chat app. Her logging counts model switches by reading `entry.claudeHandovers`, yet after one switch the later replies show nothing, and she can't tell who answered them.

The app uses `ClaudeForFoundationModels`, the beta Swift package for Apple's Foundation Models framework (OS 27 betas), with `fallbacks:`, the models on which the API retries a declined request. After a fallback, the API serves the conversation's next requests straight from the fallback model for about an hour. Those responses have no handover. To see which model served a response, Rosa reads `entry.claudeModelID`:

```swift
for case .response(let entry) in session.transcript {
  print(entry.claudeModelID)
}
```

Her token chart needs one caveat as well: `session.usage` counts the tokens of the model that served each response, not the tokens of a declined attempt.